Mounting a session's memory stores on a self-hosted Claude Managed Agents worker (beta) requires the secret that comes with the work item. Who handles that secret depends on who claimed the item. When the SDK worker polls through `run()`, or `Run()` in Go, the secret is in its hands already. A webhook handler that does its own claiming has to forward the secret to `handle_item()`, `handleItem()` or `HandleItem()`. In Python the value is read from `work.secret` and passed as `work_secret=work.secret`; the matching argument names are `workSecret` in TypeScript and `WorkSecret` in Go.